Before his agency buys a new developer tool, operations lead Henrik likes to read the vendor's security paperwork for himself. His developers have asked for Claude Code, and he has been emailing around to learn whether any audit report or certificate exists and where it is kept.

The place to go is the Anthropic Trust Center at trust.anthropic.com. Claude Code is developed according to Anthropic's comprehensive security program, and the Trust Center is where Henrik can learn more about that program and access its resources. Those resources include the SOC 2 Type 2 report and the ISO 27001 certificate, among others.

The program describes how Anthropic builds Claude Code. Day-to-day control stays with the agency, since users and their organization configure Claude Code's permissions directly, and users are responsible for reviewing proposed code and commands before approval.